A penetration tester applied through her employer to one of the programs that verify security professionals, and weeks later she cannot remember whether her account was enrolled. She is already working in a Claude Code session and would like to check from there.

Claude Code has a built-in command for this. She types it at the start of a message:

```
/access
```

The `/access` command opens a list of the verification programs that the account is in, such as the Cyber Verification Program. The list is read-only, so it answers her question about membership but does not let her change anything. Two conditions apply: `/access` requires a Claude subscription, and it requires Claude Code v2.1.334 or later. A colleague on an older version of Claude Code, or without a Claude subscription, does not meet those requirements.